**Call tools by full path from a status line script**

Full paths are the way to call other tools from the program that prints organization text above the message box in Claude Desktop on third-party (3P). The search path is short: `/usr/bin:/bin:/usr/sbin:/sbin` on macOS and Linux, and on Windows only the System32, Windows, and Windows PowerShell folders. The working directory is fixed as well, at `System32` on Windows and `/` elsewhere. Claude Desktop runs the status line program with this `PATH` and directory.